A platform engineer looks after a very large repository and doesn't want it duplicated or touched just so an AI tool can study one old application in it. In Anthropic's code-modernization plugin for Claude Code, the code for a system lives at `legacy/$system`, where `$system` is the system name given to the command. That path can be a copy, or a symlink to where the code really lives, which is how a large repository stays put. The plugin's `modernize-preflight` command states that nothing is ever copied for the user.

Before starting its checks, Claude is told to say in one line where the path points, using either the output of this command or the words "a directory in this workspace":

```
readlink legacy/$system
```

The command also tells Claude never to modify anything under `legacy/$system`.